Who is allowed to continue a paused turn? With Resumable Messages (beta), the answer is whoever received the resumption token, and the usual way to identify that party is by organization and workspace. Claude Models on Google Cloud (Google managed) identifies it differently. Consider a service that starts turns in one project while a worker in another project tries to finish them: the worker can't use those tokens. The boundary that decides this is the Google Cloud project, which replaces both the organization and the workspace in the token's scope.